**Q: There are two "stop" events in the Claude API's raw stream and I keep mixing them up. What's in each, and which one means I'm done?**

They close different things, and both payloads are tiny. In the raw Server-Sent Events (SSE) stream they read:

```
event: content_block_stop
data: {"type":"content_block_stop","index":0}

event: message_stop
data: {"type":"message_stop"}
```

`content_block_stop` ends one content block, such as a text block, and its `index` tells you which block finished. `message_stop` ends the whole message, fires once at the end, and has nothing but its `type`. That second one is your signal that the message is complete. Neither payload includes text or token counts; `stop_reason` and usage come in the `message_delta` event.